**Q: I listed section headings in my Agent Skill and wrote "something like this." I really need zero variation, though. What should I change?**

Two things: the lead-in and the detail. For strict requirements in an Agent Skill, such as API responses or data formats, introduce the template firmly, with a line like "ALWAYS use this exact template structure." Then say what belongs in each section instead of giving bare headings.

````markdown
ALWAYS use this exact template structure:

```markdown
# [Analysis Title]

## Executive summary
[One-paragraph overview of key findings]

## Key findings
- Finding 1 with supporting data
- Finding 2 with supporting data
- Finding 3 with supporting data

## Recommendations
1. Specific actionable recommendation
2. Specific actionable recommendation
```
````